Will connecting GitHub cost the agent the tools it already has? The question holds up a fintech team whose Go service runs a documentation helper for its invoicing API.

It costs nothing of the kind. In Claude Managed Agents (`client.Beta` in the Go SDK), `Tools` on `anthropic.BetaAgentNewParams` is a slice, and an MCP toolset, which brings in the tools of a declared MCP server, sits alongside the agent toolset that includes tools such as web fetch and web search:

```go
Tools: []anthropic.BetaAgentNewParamsToolUnion{
    {OfAgentToolset20260401: &anthropic.BetaManagedAgentsAgentToolset20260401Params{}},
    {OfMCPToolset: &anthropic.BetaManagedAgentsMCPToolsetParams{
        MCPServerName: "github",
    }},
},
```

Each element sets one variant of the union. The first can also carry `DefaultConfig` and `Configs` to adjust the agent toolset. The second requires a server declared under the name `"github"` in `MCPServers`, with its credentials kept in a vault attached to the session.